**Does the sandbox replace permission prompts in Claude Code, or do both apply? Which comes first?**

Both apply, with permissions first. For each shell command Claude wants to run, Claude Code checks your permission rules and permission mode to decide whether it runs at all. The Manual permission mode can ask you to approve the command, and auto mode can approve it without asking.

Bash sandboxing, once turned on, then limits the command while it runs. By default, the operating system allows or blocks the command's file writes, and a blocked write fails with an error. Claude Code also checks the websites and servers the command connects to. A command you approved can therefore still fail inside the sandbox.